Reaching results beyond a single pass comes, by Anthropic's explanation, from iterating until answers converge: some agents tackle the problem from independent angles while others attempt to refute their findings. The work is first planned from the prompt, split into subtasks, and distributed to parallel subagents, and what they return is checked before it joins one coordinated answer. This is the process Claude follows when a dynamic workflow runs in Claude Code.